# Comparison Research in the Claude App

Choosing among several vacation destinations usually means a long session with many tools: a browser for searching travel sites, a notes file for what turns up, and a spreadsheet program for putting it in order. That work typically takes hours. The Claude app can carry it out inside one conversation. A person describes the options under consideration, and Claude returns a structured spreadsheet that compares them.

Two activities make up the task. One is research, in which Claude searches online for current travel information. The other is construction, in which Claude generates a spreadsheet file with conditional formatting (cell styling that changes according to the value in the cell), formulas and embedded images. Claude handles the research and the design of the spreadsheet simultaneously, so the person does not have to gather findings first and request a layout afterward.

For a destination comparison, the result is a file with multiple sheets. It contains visual comparisons of the places, detailed ratings across 10+ dimensions, breakdowns of cost, and direct links to tourism resources. A dimension here is one basis for comparison, such as food, culture or relaxation.

Travel is only one application of this pattern. Claude can research and structure a comparison for any decision in which several options have to be weighed against each other. Products, investments and job offers are all examples. In each case the person names the candidates, and Claude does the research and organizes it so that the candidates can be judged against one another.